**Worked example: confirming a deletion with fastmcp**

Suppose a Python MCP (Model Context Protocol) server has a tool that deletes every item, and the user should confirm first. Elicitation, which pauses a tool call to collect structured input from the user, fits the job. The `build-mcp-server` skill in Anthropic's `mcp-server-dev` plugin shows this canonical fastmcp version:

```python
from fastmcp import Context
from fastmcp.exceptions import CapabilityNotSupported

@mcp.tool
async def delete_all(ctx: Context) -> str:
    try:
        result = await ctx.elicit("Delete all items? This cannot be undone.", response_type=bool)
        if result.action == "accept" and result.data:
            await do_delete()
            return "Deleted."
        return "Cancelled."
    except CapabilityNotSupported:
        return "Confirmation required. Ask the user to confirm deletion, then retry."
```

If the user submits the form with a true answer, `result.action == "accept"` and `result.data` both hold, and `do_delete()` runs.

When the user says no outright, the action is `decline`. When the user escapes or clicks away, it is `cancel`. This tool returns "Cancelled." for both, but the skill advises handling them separately where it matters: a `decline` is intentional, while a `cancel` might be accidental.

On a client without elicitation support, the `except` clause catches `CapabilityNotSupported`. The tool then returns text so that Claude can put the question to the user and call the tool again with the answer.

Changing `response_type` changes the form:

```python
await ctx.elicit("Pick a color", response_type=["red", "green", "blue"])  # enum
await ctx.elicit("Enter email", response_type=str)                         # string
```

The shorthand accepts primitives, a `list[str]` that becomes an enum, a dataclass, a TypedDict or a Pydantic BaseModel. Each of these must be flat.